Ambitious ideas that were once dropped at the planning stage for lack of time or money are now getting approved, in the view of one Runway executive. His words in Anthropic's customer story on Runway, which covers the Claude-based Runway Agent, were: "Teams are saying yes to the even more ambitious ideas, the ones that used to die in the planning meeting because nobody had the time or budget to make them." The speaker is Runway's Chief Product Officer, Anthony Maggio.